Testing a skill produces outputs, and those outputs can be evaluated against assertions. In skill-creator, Anthropic's skill for building, improving and measuring other skills, that job belongs to a specialized subagent with its own written instructions. The guidance on evaluating assertions against outputs is kept in `agents/grader.md`, inside the skill's `agents/` directory in the claude-plugins-official repository on GitHub.